**How does GC AI cope with huge document sets that overflow a model's context window?**

It built its own system for the job. A context window is the amount of text, counted in tokens, that a model can take in at once. Cecilia Ziniti, Co-founder and CEO of the Claude-powered legal platform GC AI, said in Anthropic's case study: "Many of our users are working with dozens of documents exceeding 100,000 tokens each, quickly filling available context windows." GC AI responded with a proprietary knowledge management system that makes relevant documents, sections, and metadata available at the right time for each attorney's workflow, and that manages large document sets across matters.